SDK tracing or API tracing? A developer adding OpenTelemetry to a Claude Platform project can settle this by comparing the coverage of each. Example traces help with the decision, and the content modes, limits and token counting rules are worth reading alongside them. All of this is gathered in the OpenTelemetry overview, `https://platform.claude.com/docs/en/manage-claude/opentelemetry.md`.